The **Continue with Claude** dialog box, which lets people sign up while adding a connector through Sign in with Claude (beta), is off by default for a connector's listing. It stays off until the developer asks Anthropic to turn it on. Even then, it doesn't reach everyone. Some people never see it, such as members of Claude Enterprise organizations and people on the Claude mobile apps.